An IT technician at a veterinary clinic chain keeps a spreadsheet of staff who have changed departments. Each row holds a person's name and the name of the workspace they should leave. He wants to turn every row into a removal request and wonders what he has to look up first.

Delete Workspace Member, a beta organization endpoint of the Claude API, identifies its target through two path parameters, both strings. The first, `workspace_id`, is the ID of the Workspace. The second, `user_id`, is the ID of the User being removed. Both go into the URL itself:

```
DELETE /v1/organizations/workspaces/{workspace_id}/members/{user_id}
```

Since the parameters are IDs, the technician adds two columns to his spreadsheet, one for the workspace ID and one for the user ID. Each completed row then supplies the two values for a single request.